**Q: I exported an access token for the Claude Admin API, but my invite script still seems to authenticate with my API key. Both variables are set. Doesn't the token win?**

It's the other way around. When `ANTHROPIC_API_KEY` and `ANTHROPIC_AUTH_TOKEN` are both set, the SDK and the `ant` CLI send the API key. In a Claude Console organization, run calls that invite people or that add, change, or remove members with an `org:admin` access token in `ANTHROPIC_AUTH_TOKEN`, and unset the key variable. After signing in with the latest `ant` CLI:

```bash
unset ANTHROPIC_API_KEY
ant auth login --profile admin --admin
export ANTHROPIC_AUTH_TOKEN=$(ant auth print-credentials \
  --profile admin --access-token)
```

That setup is for Claude Console. Claude Enterprise organizations follow separate user management samples.